While auditing a podcast show-notes generator, a developer finds three changing pieces near the top of its Claude API prompt: today's date, a Python dictionary of sponsor details, and a leftover debug ID. The long editorial guide below them is never read from cache.

Each piece is a silent invalidator: it alters the prompt prefix, and prompt caching reuses only an exact prefix match. There are three fixes, and this prompt needs all of them.

1. Move the dynamic piece after the last `cache_control` breakpoint, the marker that ends the cached portion. The date is needed, so it goes there.
2. Make it deterministic. The sponsor data becomes `json.dumps(sponsors, sort_keys=True)`.
3. Delete it if it isn't load-bearing. The notes don't depend on the debug ID, so it is removed.

Adding more markers would not have helped while volatile content came first.